Cheaper, faster prompts are one reason to send Claude selected pieces of a document instead of the full text. Doing so also lets Claude concentrate on the most relevant content, handles very large documents, and extends to several documents rather than just one. These four advantages belong to chunking, the practice of splitting documents into smaller pieces that underlies Retrieval Augmented Generation (RAG).